A market researcher runs focus groups on Zoom, and her developer needs only the sound and the written-out speech. He has to express that choice as a single number and doesn't know which.

The number is 9, according to the zoom-rtms skill in the partner-built Zoom Plugin (anthropics/knowledge-work-plugins repository). In Zoom Realtime Media Streams (RTMS), media types are bitmasks, meaning each type has its own flag value and several flags can be merged into one number. The skill lists Audio=1, Video=2, Share=4, Transcript=8, Chat=16 and All=32.

The flags are combined with bitwise OR, written `|`. Audio plus transcript works out as:

```
1|8 = 9
```

If the researcher later wants every type, the skill's value for All is 32. Configuration for each type is in `references/media-types.md`, which the skill also recommends checking when no audio or video data arrives.